Giving Claude tools involves tool functions and schemas, message blocks to handle and tool results to send, and Claude Academy has a lesson on each. Further lessons address multi-turn conversations with tools, multiple tools, the batch tool, tools for structured data and the text edit tool. The web search tool lesson comes last, directly ahead of a quiz that takes 5 minutes and is the fourth of nine. Together they form the "Tool use with Claude" section of the course "Claude with Google Cloud's Vertex AI".